**Phase 4: Scaling Adoption (Claude Enterprise)**

Scaling Adoption is Phase 4, the last of the four phases in Anthropic's model of a Claude Enterprise deployment. It follows Technical Setup, Change Management & Launch, and Enablement & Training, and it begins after initial deployment. The phase has three aims: expanding usage, building internal ownership, and demonstrating sustained value across the organization. Its work covers expanding across teams, measuring impact, feature rollout and governance, and sustaining momentum.